**Confused: I changed my Claude Managed Agents agent's prompt from Java, then printed `agent.version()`, and the number is the same as before. Did the update fail?**

You are reading the wrong object. `agent` is the object you held before the update, and `agent.version()` is the value you supplied in the update params. The new version comes back on the object that `update` returns, so capture the result and read from it:

```java
var updatedAgent = client.beta().agents().update(agent.id(), AgentUpdateParams.builder()
    .version(agent.version())   // input to the update
    .system("You are a helpful coding agent. Always write tests.")
    .build());
System.out.println("New version: " + updatedAgent.version());   // result
```

In Claude Managed Agents (beta, under `client.beta()` in the Java SDK), a new version appears when the update changes the agent, as a different system prompt does.